**`HTTP_PROXY` and `HTTPS_PROXY` in Claude Code**

`HTTP_PROXY` and `HTTPS_PROXY` are two environment variables that Claude Code reads for its network connections. `HTTP_PROXY` specifies the HTTP proxy server, and `HTTPS_PROXY` specifies the HTTPS proxy server. When either is set in the shell, the assignment comes before launching `claude` and lasts for that terminal session.